A tattoo-studio booking tool is adding a second Claude-powered feature, an aftercare-question bot, and the lead assumes that the three engineers already in the company's Claude Platform organization can start on it right away. The lead created a new workspace for the bot, a separate division of the organization, yet none of the engineers has access.

All three hold the organization role of user or developer, and members with those roles must be added to each workspace manually. Only organization admins and billing members receive workspace roles automatically.

When adding each engineer, the lead picks one of four roles: Workspace Admin, Workspace Developer, Workspace Limited Developer or Workspace User. Workspace Billing is not an option, because it is inherited from the organization `billing` role. Workspace roles work differently on Claude Platform on AWS and on Claude Models on Google Cloud (Anthropic managed).